Keyword-only search is what Claude Academy uses when the line "Search finds the most relevant pages for what you're looking for" is absent from under the search box. In this mode the search text goes to neither the search service nor Google Cloud. One example is a signed-in user whose organization doesn't have semantic search (matching by meaning) available. Academy also falls back to keywords when the service is unavailable.